A freelance event coordinator has a Windows tool that records her own Zoom planning calls without trouble. When it joins a call that a venue manager hosts, recording is refused, and she asks her programmer what differs.

The difference is the role. In Zoom Meeting SDK local recording on Windows, participants who are not the host need to request recording permission first. The partner-built Zoom plugin in Anthropic's knowledge-work-plugins repository handles this in its error-handling example. When `StartRecording()` returns `SDKERR_NO_PERMISSION`, the app calls `RequestLocalRecordingPrivilege()` on the recording controller, the `IMeetingRecordingController` held in `g_recordController`:

```cpp
case SDKERR_NO_PERMISSION:
    std::cerr << "No permission to record" << std::endl;
    g_recordController->RequestLocalRecordingPrivilege();
    break;
```

The request goes to the host. In the plugin's permission flow, a non-host app then waits for the `onRecordPrivilegeChanged` callback, which signals that the privilege to record was gained or lost.